Prediction-market events on the Gemini digital-asset exchange, along with their tradable contracts, can be looked up from inside Claude. A pair of tools is named for this data, one called `gemini_list_prediction_events` and the other `gemini_get_prediction_event`. Both come with Gemini MCP, the read-only plugin that the Claude plugin marketplace on claude.com lists under the title "Gemini".